# Annotated configuration: one settings file for three AWS routes to Claude

An application that can call Claude through AWS in more than one way benefits from keeping each route's values together. The keys below belong to the application itself, and `{region}` and `{endpoint}` are placeholders.

```yaml
claude_platform_on_aws:
  host: "aws-external-anthropic.{region}.api.aws"
  api: "/v1/{endpoint}"
  client: AnthropicAWS
bedrock_mantle:
  host: "bedrock-mantle.{region}.api.aws"
  api: "/anthropic/v1/messages"
  client: AnthropicBedrockMantle
bedrock_runtime:
  host: "bedrock-runtime.{region}.amazonaws.com"
  api: "Converse / InvokeModel"
  client: AnthropicBedrock
```

**Hosts.** Claude Platform on AWS, the offering that Anthropic operates, and the Amazon Bedrock `bedrock-mantle` offering both end in `.api.aws`. Only Amazon Bedrock `bedrock-runtime` ends in `.amazonaws.com`, so a shared suffix variable would be wrong for one block.

**APIs.** The first block speaks the Claude API itself, with paths of the form `/v1/{endpoint}`. The second exposes the Messages API under an `/anthropic` prefix, at `/anthropic/v1/messages`. The third is Bedrock's own interface, Converse or InvokeModel.

**Clients.** `AnthropicAWS`, the SDK client for Claude Platform on AWS, is in beta, and its name varies by language. `AnthropicBedrockMantle` serves `bedrock-mantle`. For `bedrock-runtime`, the Bedrock SDK is an alternative to `AnthropicBedrock`.

**Credentials.** The file leaves these out because they depend on the method chosen. AWS IAM authentication with SigV4 (AWS request signing) is available on all three routes. If the application uses API keys instead, it needs two kinds: a Claude Platform on AWS API key for the first block, and an Amazon Bedrock API key for the second and third.